A subject pattern is an optional client authentication setting on a Claude Platform OAuth (beta) app. When one exists, the `sub` claim of the client assertion (the identity provider's JWT) has to match it. `sub` is the subject of the app's back end, for example `workload:prod:claude-integration-backend`. The pattern matters because `auth.claude.com` accepts every JWT from that provider that fits the subject pattern and the claim conditions. Both settings can be narrowed.